**Q: Agent SDK. My MCP server's tools aren't in `allowedTools`, but a hook calls the server. Does that count as naming it?**

It can. In the Claude Agent SDK, a "named server" is an MCP server your configuration refers to, which earns it up to 2 seconds of first-turn wait while it is still connecting. An `mcp_tool` hook names the server it calls, provided the hook is configured on one of these event kinds:

- prompt-submission
- tool-use
- permission
- subagent
- task
- elicitation
- worktree

Listing one of the server's tools in `allowedTools`, or in a `permissions.allow` rule in the `settings` option, is the other route to the same status. Naming of either kind had no effect on the first-turn wait before Claude Code v2.1.284.